A video-captioning vendor has heard back from a film distributor: Anthropic approved its application for zero data retention (ZDR), and it linked its user profile to the approved organization. Yet the profile retrieved from the Claude API still doesn't show `data_retention_exemption` as `active`.

With the end customer's side checked, the vendor inspects its own setup:

- Every prerequisite is met: a Legacy ZDR arrangement, Anthropic's approval of the vendor for Enterprise Frontier Safeguards, an organization on the Claude API set to **Customer use** and without HIPAA readiness, and an admin who can accept the terms.
- The **Platform Zero Data Retention terms** were accepted in the Verification Portal.
- The user profile's `access_type` is `application`.

If the distributor is approved and the status still isn't `active`, the vendor asks its account team to have Anthropic check the user profile. Until then, the distributor's requests use the workspace with 30-day retention.